According to the commerce-evals skill in the commerce-builder Claude Code plugin (anthropics/commerce-agents), an eval case that fails after a change has one of two explanations. Either the change broke the behavior, or the case encoded a stale behavior. The skill says to fix whichever of the two it is, and to state in the commit which one it was.